**Duplicates in organization webhooks**

Duplicates are repeat deliveries of a single event to an organization webhook endpoint (Claude API, beta), and Anthropic's delivery system can produce them. Every copy carries the event `id` of the original. That value is also sent in the `webhook-id` header, so the two always match. A receiver should keep track of the values it has handled and drop any delivery whose `id` it has already seen.